**The building blocks of Claude Managed Agents**

Claude Managed Agents is assembled from four core pieces that fit together: agents, sessions, environments and vaults. A developer meeting the product for the first time can learn most of its shape by following the shortest working code path, which has four steps in a fixed order:

1. Agent
2. Environment
3. Session
4. Stream

The two lists overlap without being identical. Agents, environments and sessions appear in both. The stream is the last step of the minimal path but is not counted among the four core pieces, and the vault is a core piece that the minimal path does not pass through.

Three of the pieces have a lifecycle worth learning early. An agent's lifecycle includes four operations: create, update, list-versions and archive. A session moves through status transitions, with defined semantics for being idle and for being terminated, along with rules for resuming. A vault, which is the piece that holds credentials, can be created and archived. Credentials can be added to a vault and rotated, and OAuth refresh is covered as part of the vault feature.

Archive therefore shows up twice in the vocabulary, once as an agent operation and once as a vault operation. The session vocabulary is different: its words are idle, terminated and resume.